At month end, a bookkeeper is trying to match what was billed against what came in, and to see which bills were reduced by a credit. He works with Claude and would like it to pull these records from Tabs, where his employer keeps billing data.

Seven tools in the Tabs MCP connector concern this work. The connector lets AI assistants like Claude query billing, revenue and contract data over the Model Context Protocol (MCP). For invoices it has `invoices_get` and `invoices_list`. For payments it has `payments_get` and `payments_list`. Credit memos have three tools: `credit_memos_get`, `credit_memos_list` and `credit_memos_by_invoice`. With the connector in place, the bookkeeper asks his questions in natural language, and Tabs says no custom integration code is required.